**Four mistaken beliefs about Claude Tag reply modes**

The `reply_mode` setting determines how Claude takes part in a Slack channel. These corrections apply to the Claude Tag API, which is in beta (header `experimental-claude-tag-2026-10-21`) and available to Claude Enterprise organizations only.

**"Read-only mode freezes the reply mode."** It doesn't. In Claude Tag read-only mode, a person can still pick a mode in Slack or claude.ai, and the stored `reply_mode` is replaced by that pick.

**"Sending `null` resets a channel."** A channel that stores a mode answers `null` with `400`. The default behavior is restored by storing the default mode, `automatic`, in which Claude reads the channel and replies when it can help:

```json
{"settings": {"reply_mode": {"type": "automatic"}}}
```

**"A source of `default` proves that Claude is in `automatic`."** When a channel stores no mode, its JSON has `null`, and a read of the values that apply (`include_inherited` set to `true`) gives the source `{"type": "default"}`. Neither value rules out a mode that a person chose in Slack and that was never stored, such as one chosen before setup. Claude follows that mode, and the API can return it on a later read instead of `null`.

**"Every channel without a stored mode starts the same way."** An on-call setup changes the start. When a person attaches the channel to one before Claude's first use, the channel can begin at `always_awake`, which acts like `automatic` except that Claude doesn't stop reading the channel on its own. The person who attached it can select a different mode. For a channel that stores nothing, Claude uses `automatic` when neither of these happened: no unstored choice in Slack and no such on-call attachment.